**Q: We run a lot of workloads. My understanding is that Workload Identity Federation on the Claude Platform has to be configured by hand in the Claude Console, one identity at a time. Is there really no API for it?**

There is an API for it. Configuration of Workload Identity Federation (WIF) is fully programmatic for organizations operating at scale. Anthropic's June 17, 2026 announcement described new Admin API endpoints that let you create and update three kinds of object: issuers, service accounts and federation rules. Service accounts give each workload its own identity, roles and audit trail, and federation rules bind external identities to those service accounts. The Claude Console's guided setup flow is also available, but it is not the only route.